# Review notes on a draft announcement about Claude skill and plugin scanning

An administrator drafted a notice about skill and plugin security scanning, the Claude Enterprise feature that checks added skills and plugins for misuse of their access. Four sentences need correcting.

**Draft: "Every Enterprise organization has scanning."**
This overstates it. Scanning is on by default for Enterprise organizations that hadn't chosen a setting before October 2, 2026. It doesn't apply at all where an organization uses customer-managed encryption keys (CMEK), zero data retention (ZDR), or HIPAA configurations.

**Draft: "All plugins and MCP servers are scanned."**
Two exceptions are missing. Plugins from Anthropic and partner catalogs are outside the organization's scan, and the **Inventory** tab shows them as **Not scanned** while scanning is on. MCP servers aren't scanned either.

**Draft: "If it passed, it's safe to install."**
A pass shows only that the scan found no sign of the skill or plugin misusing its access. It is no guarantee of safety in every way. The notice should tell members to add skills and plugins only from trusted sources.

**Draft: "A failed sync never interrupts your work."**
That holds only in one case. When a new version of a repository-synced plugin fails, members stay on the previous version if the plugin says it's still available. If not, the plugin is unavailable to them until a version passes, ends in a warning, or is allowed.